Choosing `BetaManagedAgentsAutoPolicy`, the C# form of the `auto` permission policy in Claude Managed Agents (beta), gives the application a job at run time. A tool call can pause for approval, and the answer comes from the loop that reads the session's streamed events. That loop replies with a confirmation event carrying the call's ID and a result of `"allow"` or `"deny"`. When nobody is watching the run, deny, and never allow every paused call.

```csharp
// id identifies the paused call; allowed is your decision.
var answer = new BetaManagedAgentsUserToolConfirmationEventParams
{
    ToolUseID = id,
    Result = allowed ? "allow" : "deny",
};
```